**Three habits for handling Zoom OAuth permissions**

Asking for no more access than an app needs, picking narrow granular scopes when only a specific operation is required, and recording in the code which scopes are required: these three habits concern Zoom OAuth scopes, the strings that limit API access. They are the best practices named in the scopes-architecture guide of the Zoom plugin, a partner-built Claude plugin in Anthropic's knowledge-work-plugins repository. The guide titles them "Request Minimum Scopes Needed", "Use Granular Scopes for Specific Operations" and "Document Required Scopes".